**Why an excluded employee is still being checked**

At a game studio, the security lead wants two writers to stop hitting denials while drafting dialogue in Claude. The studio's Claude Enterprise organization uses Inference hooks, which route prompts to an AI security server for an allow or deny verdict. She excluded a role and assigned it to both writers, yet one is still inspected.

Holding an excluded role is only half the condition. A member is left out only if that member is also set to **Custom roles**, so the second writer's setting is the first thing to check.

Three other limits apply. The selector offers only custom roles that the organization created, never the built-in ones. Changing exclusions requires identity management permission. An exclusion applies to a user's interactive sessions. Who holds each role is managed on the roles admin page, through **Manage roles**.